Giving a member on an Enterprise custom role access to Claude Code Projects (public beta, where Claude runs related work as parallel threads) takes more than the permission named **Projects**. Five others must be on alongside it. Three sit with it in the role's Chat section: **Chat**, **Code execution and file creation**, and **Chat and Cowork unified**. Two are in the Claude Code section, **Claude Code** and **Claude Code cloud sessions**, and holding a **Standard** or **Chat** seat doesn't exempt a member from them. All six are set at claude.ai/admin-settings/roles, the **Organization settings > Roles** page.